**What problem was YMCA South Australia trying to fix when it brought in Claude?**

Scale, according to Anthropic's case study. Every site in the YMCA South Australia network generates its own membership, attendance, financial and program data. That information sat in multiple databases and ran to thousands of records, which made comparing performance across sites hard. Because the effort was manual, cross-site analysis wasn't happening as often or as deeply as the organization needed.

Data analysis was only part of the load. The organization also had to produce a high volume of communications, operational documentation, tender submissions and stakeholder reports, and it had limited capacity to do so.